**What's `client_assertion_type` supposed to be?**

*I have a JWT from our identity provider for Sign in with Claude. There's a second field I can't work out, and I'm unsure any JWT will do.*

The type is a constant string. In Python:

```python
JWT_BEARER = "urn:ietf:params:oauth:client-assertion-type:jwt-bearer"
```

Send that as `client_assertion_type`, together with the JWT as `client_assertion`. A client assertion is a short-lived JSON Web Token, issued by your identity provider, that authenticates your app to `auth.claude.com`.

Not just any JWT will do. Its `aud` (audience) claim must be the **Expected audience** shown on your app's **Client authentication** tab, so compare the two before you send it. These two fields apply only to apps that authenticate with an assertion; public clients and apps with a client secret omit them. The feature is in beta.